**`vo.embed` for search keywords**

`vo.embed` is the Voyage AI call that converts a search keyword into an embedding (a vector of numbers) in the Claude Cookbook's Pinecone RAG tutorial, a Python notebook from February 18, 2024 written for claude-2.1. The keyword is passed inside a one-item list, the model is `voyage-2`, and `input_type` is `"query"`. The tutorial's Pinecone index was created with dimension 1024 because that is the dimensionality of voyage-2 embeddings, so the keywords use the model the index was built for.

```python
query_embed = vo.embed([keyword], model="voyage-2", input_type="query")
```